`revenue-accelerator.md`, the Revenue Accelerator reference in the partner-built Zoom plugin for Claude, is intended for endpoint discovery and inventory. Its HTTP methods and paths are generated from the `paths` object of the official Zoom API Hub document. The file also sets a boundary for a neighbouring folder in the rest-api skill: `../examples/` is there for orchestration patterns, and the file says not to treat that folder as canonical for path names.